**Showing Claude API citations as numbered references**

An app that wants footnote-style answers, like those in academic papers, has to convert structured citation data into markers that a reader can follow. With the Claude API citations feature and the Anthropic Python SDK, the approach is to loop over the response's content blocks, keep those of type `"text"`, and add ` [1]`, ` [2]` and so on after any block that carries at least one citation. The Claude Cookbook packages this as `visualize_citations`, which is called on a response returned by `client.messages.create`:

```python
formatted_response = visualize_citations(response)
print(formatted_response)
```

The helper is notebook code that a developer defines, and the notebook sets its model to `claude-sonnet-5-5`.